Consider an agent whose cloud environment uses `limited` networking with `allowed_hosts` set to `["api.example.com"]` and nothing else enabled. Code in its sandbox then sends a request on port 443 to a different host. Claude Managed Agents (beta) refuses it, and the same would happen on port 80. What comes back is a 403 response that includes the name of the host that was blocked.